**Q: Just checking before I start: some required charts in the initiating-coverage skill need outside market data, not just my own research and model, correct?**

Correct, two of the 25 required charts do. In Task 4 (Chart Generation) of the initiating-coverage skill, part of the equity-research plugin in the anthropics/financial-services repository, chart_01 Stock Price Performance relies on external data from Yahoo Finance, Bloomberg or Alpha Vantage. chart_34 Historical Valuation Multiples relies on historical P/E (price to earnings) and EV/EBITDA (enterprise value to EBITDA) figures from Yahoo Finance or Bloomberg. Alpha Vantage is named only for the stock price chart. The other 23 required charts come from Tasks 1, 2 and 3 of the skill.